**Why Claude Desktop ignores a gateway address from the bootstrap server**

Priya, a platform engineer at a logistics firm, hosts a bootstrap server, the HTTPS endpoint that returns each Claude Desktop user's configuration as JSON. She moves the inference gateway to a different host, updates `inferenceGatewayBaseUrl` in the response, and finds that the app ignores the new value.

The cause is origin pinning. When no `bootstrapOidc` is set (device-code or request-headers mode), `inferenceGatewayBaseUrl`, `inferenceVertexBaseUrl`, `inferenceBedrockBaseUrl`, and `inferenceFoundryBaseUrl` must share the origin of `bootstrapUrl`, or the app ignores the key. Priya needs to serve the gateway from the same origin as `bootstrapUrl`.

Pinning covers only those four keys. A response can still choose the inference provider, the account that receives requests, and MCP servers on other hosts, so she has to protect the bootstrap server in every authentication mode.